# How to take one customer from the EFS list to a dedicated workspace

These steps suit a platform on Claude Platform that checks its customers' eligibility for Enterprise Frontier Safeguards (EFS) itself. Where customers apply to Anthropic directly, the platform gets no list and marks no one.

1. **Obtain the eligibility list.** Download it with the API; the list and marking samples need the latest client SDK or `ant` CLI. The Claude Console offers no download. If the API isn't an option, the Anthropic account team sends each version on request as a CSV file with the version's ID.
2. **Create the user profile.** Use the API when the Console shows no **Add user profile** control.
3. **Mark the customer as eligible.** Do this only for a customer you found eligible, and never for a user profile that represents your whole application. If the Console has no **Eligibility list version** control, it can't record a list match, so make the mark with the API. If the version you matched against isn't offered under that control, match against the newest list first.
4. **Dedicate the workspace.** The checkbox **Use this workspace exclusively for one of your customers** needs at least one user profile, which is why step 2 comes earlier. Ask the account team if it's still missing.
5. **Avoid the three refusals.** Anthropic refuses to turn on EFS or turn off Anthropic Human Review while the Compliance API is off, so turn that API on. It refuses both changes on the Default Workspace, so pick another workspace. It also refuses a bucket or key while Human Review is on. For that case, send a single Admin API request that sets both storage fields, attaching the bucket and turning off Human Review together.